**Configuring more than tools and permissions**

Tool approval and edit approval are only part of what can be configured on a Claude Agent SDK agent. A custom system prompt and MCP servers also have settings, which sit beside `allowedTools` and `permissionMode` in the options given to `query`. They are called `systemPrompt` and `mcpServers`, and the option set includes others too. Python's `ClaudeAgentOptions` spells the first one `system_prompt`:

```python
options = ClaudeAgentOptions(
    allowed_tools=["Read", "Glob"],
    permission_mode="acceptEdits",
    system_prompt="You are a senior Python developer. Always follow PEP 8 style guidelines.",
)
```